# Code Review: Progress Notifications from an MCP Server

Under review is the progress output of a server implementing the Model Context Protocol (MCP), specification version 2026-07-28. The client had one active request, carrying the progress token `"abc123"`. The server emitted these messages, the last one after it had already sent the method response:

```json
{"jsonrpc": "2.0", "method": "notifications/progress", "params": {"progressToken": "abc123", "progress": 50, "total": 100, "message": "0x1F"}}
{"jsonrpc": "2.0", "method": "notifications/progress", "params": {"progressToken": "abc123", "progress": 50, "total": 100}}
{"jsonrpc": "2.0", "method": "notifications/progress", "params": {"progressToken": "xyz789", "progress": 60, "total": 100}}
{"jsonrpc": "2.0", "method": "notifications/progress", "params": {"progressToken": "abc123", "progress": 100, "total": 100}}
```

**Line 1, suggestion.** The `message` field is optional, but when present it SHOULD give relevant progress information that a person can read. An internal code like `0x1F` tells a reader nothing.

**Line 2, blocking.** The value 50 is repeated. `progress` MUST increase with every notification, and that holds even when the total is unknown.

**Line 3, blocking.** No request supplied `"xyz789"`. A progress notification MUST reference only a token that was provided in an active request and is associated with an in-progress operation.

**Line 4, blocking.** This update followed the method response. Notifications belong between the request and the response, and they MUST stop after completion.

**General, suggestion.** The server has no limit on how quickly it emits updates. Servers and clients alike SHOULD implement rate limiting to prevent flooding.